An analyst tracks prompt size for a travel agent bot with a short Python script. It worked until she added a tool that lets the model find other tools on demand; now the counting call refuses the request.

On the Claude API, `count_tokens` rejects server tools such as the tool search tool. The workaround is to send a real request limited to one output token and read the billed input from its usage. Below, `client` is `anthropic.Anthropic()`, and `MODEL`, `SYSTEM` and `TOOLS` are her own variables:

```python
tool_search = {"type": "tool_search_tool_regex_20251119", "name": "tool_search_tool_regex"}

usage = client.messages.create(
    model=MODEL,
    max_tokens=1,
    system=SYSTEM,
    tools=[tool_search] + TOOLS,
    messages=[{"role": "user", "content": "Find a flight to Lisbon."}],
).usage
print(usage.input_tokens)
```

The Claude Cookbook's cost optimization guide (August 9, 2026) measured its deferred-tools prefix of 1,696 tokens this way.